To get reviewers into a prototype you built with Claude Design, you choose who may open it and whether they may only look, also leave comments, or make changes themselves. The control for this is Share. Invited people need their own Claude account, and the sharing options vary by plan, as described in the Help Center article Share artifacts. Until you use Share, nobody else can open the design.